A user with a Claude Code session saved on a Linux or macOS machine reached over SSH can carry that conversation on in Claude Desktop instead of starting over. This works when three parts all use Amazon Bedrock: the user's device, the host, and the saved session itself. Claude Desktop 6.28899.6 is the earliest version that supports it. The entry point is `/resume`, typed in a new session on the SSH host.